An astronomy club's Claude agent prepares star charts and target lists before each observing night, and the organizer wants every run's output in its own folder on a laptop.

With Claude Managed Agents (beta) and the C# SDK, have the agent write to `/mnt/session/outputs/`, then save those files like this:

```csharp
var outDir = Directory.CreateDirectory(Path.Combine("session_files", session.ID));
var files = await client.Beta.Files.List(new() { ScopeID = session.ID, Betas = ["managed-agents-2026-04-01"] });
await foreach (var file in files.Paginate())
{
    if (file.Downloadable != true) continue;
    using var download = await client.Files.Download(file.ID);
    await using var target = File.Create(Path.Combine(outDir.FullName, file.ID));
    await (await download.ReadAsStream()).CopyToAsync(target);
}
```

The folder takes its name from the session ID. `ScopeID` limits the list to that session and requires the `Betas` value beside it. Files that aren't downloadable are skipped, and each path uses `file.ID` because the agent or the uploader picked the filename. Listing can trail the session going idle by a few seconds, so retry for a missing chart.